**The eval I inherited for our Claude integration has a thorough README explaining how cases are scored. Can I audit it from that?**

No. Audit the eval's actual code, config and data, not its README. The README is a description, while the scores come from what the runner, grader, configuration and case files really do and contain. For each check in the audit, open the thing it concerns: read the grader's code to judge the scoring, read the harness code and config to judge how cases are run against the Claude API, and load the case data to judge the tasks. Base your conclusions about soundness on those artifacts.